The AI Workflow Builder from n8n serves two groups differently, according to the Claude customer case study on n8n. For experienced users it offers speed: it delivers roughly 80% of a target workflow without manual assembly, and engineers handle the final refinements. For first-time users it offers a starting point, since many choose n8n for unique use cases that its thousands of templates don't cover. Ophir Prusak of n8n's Product Marketing team said it helps them "get over that initial mental hump of 'I don't know what I don't know.'"